An engineering lead reviews plugins before his analytics team adopts them, and he wants a plain inventory of what a blockchain data plugin would add to Claude. He opens the Allium listing in the Claude marketplace.

Under "What's included", the Allium plugin names six components: allium-investigation, bridge-analysis, dashboard-design, data-matching, dex-analysis and explorer-visuals. It also includes one command, `/allium-query`, which answers a blockchain data question with SQL against Allium. Three agents complete the list: dashboard-builder, which creates or updates Allium Explorer dashboards from existing queries; docs-expert, which answers questions about Allium itself; and sql-expert, which writes, debugs or optimizes SQL against Allium's blockchain data. With that inventory he can match each part to a job his team already does.